A training coordinator built several Claude artifacts that appear on Explore, and she asks Marcus, an owner of their Claude Team organization, whether anyone is opening or reusing them. Marcus checks Analytics > Claude Chat and finds only creation figures: artifacts created per day, the percentage of users with 1 or more artifact, and the top 10 users by artifacts generated.

The numbers he needs are in a different place. Views and reuses of artifacts on Explore are shown to owners as Explore usage, located in Organization settings > Artifacts. Marcus opens Organization settings, goes to Artifacts, and reads Explore usage there. The Claude Chat analytics page on Team and Enterprise plans tells him who is generating artifacts, while Explore usage tells him about the views and reuses those artifacts receive on Explore.